**Code review: `analyze_tweet_sentiment` (Claude API, Python SDK)**

Submitted code, where `tools` holds two definitions, `print_sentiment_scores` (takes positive, negative and neutral scores) and `calculator` (adds two numbers):

```python
def analyze_tweet_sentiment(query):
    response = client.messages.create(
        model="claude-haiku-5-5",
        max_tokens=4096,
        tools=tools,
        tool_choice={"type": "auto"},
        messages=[{"role": "user", "content": query}],
    )
    print(response)
```

**Comment 1: `auto` is the wrong mode.** This function must score every tweet, but `auto` lets Claude decide whether to use a tool at all. With this same setup, Claude Haiku 5.5 replied conversationally to one tweet and called `calculator` for another. Force the sentiment tool instead, and keep passing the whole `tools` list.

**Comment 2: keep the model compatible.** Forced `tool_choice` works on `claude-haiku-5-5`. Switching to Claude Opus 5.5, Claude Sonnet 5.5 or Claude Fable 5.1 would produce a 400 error.

**Comment 3: limit the turn to one call.** Since the function wants a single result, put `disable_parallel_tool_use` set to `True` inside `tool_choice`; forcing alone still lets Claude call other tools alongside.

**Comment 4: the raw tweet is not a prompt.** Forcing a tool does not replace basic prompt engineering. Say what the task is and enclose the tweet in XML tags.

Revised version:

```python
def analyze_tweet_sentiment(query):
    prompt = f"""
Analyze the sentiment in the following tweet:
<tweet>{query}</tweet>
"""
    response = client.messages.create(
        model="claude-haiku-5-5",
        max_tokens=4096,
        tools=tools,
        tool_choice={
            "type": "tool",
            "name": "print_sentiment_scores",
            "disable_parallel_tool_use": True,
        },
        messages=[{"role": "user", "content": prompt}],
    )
    print(response)
```